`chat_cowork_unified_metrics.sessions.message_count` explains an apparent inconsistency in the List User Activity endpoint of the Claude Enterprise Analytics API. When no `project_id` filter is applied, some project chat messages count in this field. With the project activity fix scheduled for November 24, 2026, a request filtered by `project_id` was to count most previously omitted project messages, so a user's chat `message_count` could be higher with the filter than without it.